# How to copy text from Claude Code running over SSH

Use these steps when Claude Code runs on a remote machine and copied text never shows up on your local clipboard.

**1. Know the route.** A remote Claude Code process can't run a local clipboard tool. Outside tmux, both `/copy` and a selection made in fullscreen rendering (the mode where Claude Code scrolls the conversation itself) send the text as OSC 52, an escape sequence that your terminal may accept or ignore. Don't treat `sent N chars via OSC 52` or the `/copy` message as confirmation.

**2. Check your terminal.** In iTerm2, turn on **Settings > General > Selection > Applications in terminal may access clipboard**. Until then, iTerm2 ignores the sequence. macOS Terminal.app has no OSC 52 support, so go to step 3 or 4.

**3. Select natively.** Hold `Option` in iTerm2 or `Fn` in Terminal.app as you drag, then copy with the terminal's normal shortcut, for example `Cmd+C`.

**4. Make native selection last for the session.** Set this variable on the remote machine so that your terminal handles selection throughout:

```bash
export CLAUDE_CODE_DISABLE_MOUSE=1
```

**5. Fall back to the file.** Each time you run `/copy`, Claude Code also writes the copied text to a file and prints its path, which helps when the clipboard write never reaches your terminal. If you need only one snippet, `/copy` can take a single code block in place of the entire response.